**We enabled TLS on the egress gateway after upgrading self-hosted Claude Managed Agents. At what point in a rollback do I deal with that?**

Early, while the new release is still running. TLS for the egress gateway is among the settings that you have to undo before stopping the new release. It may not be your only one, so look up every setting added since the upgrade in the documentation that ships in the new archive, which gives each setting's rollback steps. The same archive's `CHANGELOG.md` lists extra work for going back from each release. Keep a record of everything you undo.